**Q: A competitor holds a patent whose number starts with D. I figured ip-legal's FTO triage would chart it like any other patent. Will it?**

It won't. A `D` prefix marks a design patent, and the `fto-triage` (freedom-to-operate triage) skill in the ip-legal plugin of Anthropic's claude-for-legal repository does not analyze those. According to the skill, design patents use an entirely different test from utility patents: the ordinary observer test under *Egyptian Goddess, Inc. v. Swisa, Inc.*, 543 F.3d 665 (Fed. Cir. 2008) (en banc). That test looks at overall ornamental appearance and involves no claim chart.

Claude is told to flag any design-patent overlap as a separate workstream and route it to the `infringement-triage` design patent branch and to design patent counsel.